**Design note: operating the bucket behind an Enterprise Frontier Safeguards workspace**

On Claude Platform on AWS, Enterprise Frontier Safeguards (EFS, beta) is enabled from the workspace's view of the Data retention page in the Claude Console. You choose the **Enterprise Frontier Safeguards** card, your storage, and optionally a key, then commit them together in one save. This note covers what the bucket means for operations afterward.

**Contents.** The bucket selected under **Sealed Safety Data storage** receives prompts, responses, and model reasoning encrypted in Anthropic's format. Owning the bucket doesn't let your team read this Sealed Safety Data.

**Cutover.** Sealed Safety Data might land in Anthropic-managed storage until the selection takes effect, including for new workspaces and for organizations with Legacy Zero Data Retention. Restrict the workspace to non-sensitive test requests until 10 minutes have passed since the first new object appeared under `slab/` or `safeguards-data/slab/`.

**Review duty.** The save switches Anthropic Human Review off, and it stays off under EFS. When the change takes effect, Anthropic's small, specialized team no longer looks at new prompts and responses, and your team takes over reviewing Safety Cases.

**Failure.** Anthropic can't write to a broken bucket. Anything not recovered is deleted roughly 1 day after it was sent, so report a failure to your Anthropic account team as soon as you see it.

**Change.** While the workspace is on EFS, a saved **Safety Case and Transcript storage** bucket can't be cleared, and a move requires asking the account team first. A bucket in use is bound to the organization in a way you should treat as permanent, and its storage destination can't be deleted.